**Server tools can run twice during schema mismatch recovery**

A server tool that executed during a Claude API request can execute a second time when your application repeats that request. This matters when recovering from a structured outputs response that didn't fit its schema. The recovery is to discard the response and have your own code resend the request, since it is valid and has a chance of succeeding; on a message thread, the resend goes in a new create request. The stop reason that calls for this sequence, on models later than Claude 5.5, is `schema_enforcement_failed`.